**Result size and programmatic tool calling**

Programmatic tool calling is worth more as tool results grow. With this Claude API feature, code in a code execution container (`code_execution_20260120` or later) receives tool output first, so large results can be filtered, aggregated or summarized before anything reaches Claude's context. This Python fragment, of the kind Claude writes, keeps only error lines:

```python
log_text = await fetch_logs({"server_id": server_id})
errors = [line for line in log_text.splitlines() if "ERROR" in line]
```

The opposite case is a small number of calls with small responses. There, container and script overhead can exceed the savings, particularly on a conversation's first turn.